The IT contractor for a chain of garden centers has been asked to automate which store networks may reach the company's Claude Enterprise organization. He needs a credential, and he plans to borrow a key from the parent company, which runs a different Claude Enterprise organization.

The borrowed key won't reach the list that he needs. For the IP allowlist endpoints of the Claude Admin API (beta), a Claude Enterprise organization uses an Enterprise Admin API key, and that key reaches only the list of the organization where it was created.

The person to ask is the primary owner of the garden center chain's organization. The primary owner creates the key in claude.ai, inside the organization whose list is to be managed. Because the contractor's automation changes the list, the key needs the `write:ip_allowlist` scope, which allows both reading and replacing.